**Q: What does a tool definition look like when its whole job is JSON extraction with Claude?**

In the Python examples of the April 2024 Claude Cookbook recipe on extracting JSON with tool use, each tool is a dictionary inside a `tools` list, with three keys: `name`, `description` and `input_schema`. The schema describes the output. It has `"type": "object"`, a `properties` map that gives each field a `type` and usually a `description`, and a `required` list of field names. Here is a trimmed version of the recipe's summary tool:

```python
tools = [
    {
        "name": "print_summary",
        "description": "Prints a summary of the article.",
        "input_schema": {
            "type": "object",
            "properties": {
                "author": {"type": "string", "description": "Name of the article author"},
            },
            "required": ["author"],
        },
    }
]
```

More fields go under `properties` in the same form.